An auction house's lot-description tool empties its Claude Team plan's pooled API credits well before each refresh. It uses one model for every step, repeats a long house style guide in each request, and processes next month's catalog item by item although nobody is waiting for the results.

Each habit matches one way to use fewer Claude API credits. Choosing a model that fits each task addresses the first, since the model is a main factor in monthly cost. Prompt caching is meant for repeated context, which describes the style guide. The Message Batches API handles work that doesn't need an immediate response, such as the catalog run, and it costs 50 percent less.

The developer can check pricing before changing models, then follow the effect on the Cost page in the Claude Console at `platform.claude.com/spending/cost`.